After entering his bucket details in the Zoom developer portal last week, Tomás, an IT administrator for a fitness-class app, isn't sure whether the settings still work. He wants to check before tonight's session is recorded.

Tomás uses Zoom Video SDK BYOS (Bring Your Own Storage), which saves cloud recordings directly to an Amazon S3 bucket. The BYOS guide in the Zoom plugin of Anthropic's knowledge-work-plugins repository describes a built-in check for a storage location:

1. Click **Manage Storage**.
2. Click the **ellipsis** → **Verify**.

This check tests three things: the region, the bucket, and the credentials. **Manage Storage** sits under **Account Settings** → **General** → **Communications Content Storage Location**, the same place where BYOS is toggled on, so Tomás can run Verify from the page where he first added the bucket.